**Q: Something in our memory store changed and I'd like to know when, and ideally who did it. Does the `anthropic_beta_memories` data source tell me that?**

It gives you the time directly and points you to the author. Items from this Anthropic Terraform provider data source carry `created_at`, when the memory was created, and `updated_at`, when it was last changed. Both are strings in RFC 3339 format.

For the author of the last change, take the item's `memory_version_id`, the `memver_...` ID of the version holding the current content. Then look at `created_by` on the memory version that this ID references.